# Looking for a Claude batch that doesn't show up

When a batch of Claude requests seems to be missing, check which Claude Console Workspace the current request runs in and which one the batch was created in. Visibility follows the Workspace: a request can view all the batches, results included, that were created within its own Workspace. That boundary exists because Message Batches are scoped to a Workspace.